# Decision guide: fixing `No LLM gateway` in Claude Code agent view

**Applies to:** background sessions in Claude Code's agent view (research preview, opened with `claude agents`) that should send requests through an LLM gateway set by `ANTHROPIC_BASE_URL`.

**What the message means.** The session never received your gateway `ANTHROPIC_BASE_URL`, so its requests fail. Claude Code held the value back because you dispatched, woke, or restarted the session from a directory that differs from the folder named in the message. Typical triggers are dispatching into a repository with `@<repo>` and waking a stopped session with `claude attach` from another directory.

**The deciding question:** where is your gateway set?

| Where the gateway is set | What to prepare | Where to run `claude respawn <id>` |
| :- | :- | :- |
| Exported in your terminal | A terminal with the gateway variables exported | In the folder the message names, after `cd` |
| In the settings of the project where you used agent view | `ANTHROPIC_BASE_URL` and its credential in a settings file's `env` block | Any directory |

**Exported gateway.** Use the respawn command printed in the message. The supervisor, the process that runs background sessions, must also have been started from a shell that exported the same gateway, or the value won't reach the session. If it wasn't, restart the supervisor from the terminal where you respawned, and run the respawn command a second time.

**Gateway in project settings.** A respawned session reads two files that work for this fix: `~/.claude/settings.json`, and `.claude/settings.local.json` in the session's own project. Put both the URL and the credential in the `env` block of either one, then respawn to restart the session on the gateway.